**Removing content from new chats and Cowork sessions**

To stop new chats and new checkbox-following Cowork sessions from exporting content over OpenTelemetry, an admin on a Team or Enterprise plan stores a selection with nothing in it. The method depends on the current state in Organization settings > Data and privacy. With a selection already saved, the admin clears all Content capture checkboxes and saves. With none saved, the admin uses Save with none selected. Either route requires that the checkboxes show, which isn't yet true for every organization, and earlier chats and sessions may keep carrying content for a time.